**Our other scanner dumps a long list of findings and I doubt many are real. Can Claude Code sort through them?**

Yes, with Vulnerability Triage, a feature of the Claude Security plugin for Claude Code. It takes a list of findings you already have and checks whether each one holds up against your code. Two kinds of list work as input: a SARIF 2.1.0 file that another scanner produced, or the `CLAUDE-SECURITY-<timestamp>/` directory from an earlier scan by the plugin. If your scanner exports SARIF 2.1.0, pass the file's path:

```text
/claude-security triage results.sarif
```

One caution applies to either input: triage a list only when it comes from a source that you trust.